**If my security agent can read all our logs, that's all it needs to investigate, right?**

No. As Anthropic's Michael Moore puts it in his December 2026 article "Seven security projects for defenders to start now," logs say what happened but not whether it matters. He recommends also giving agents read access to the context analysts carry in their heads: source code, asset inventory, service ownership, network topology, change records, and past incident reports. He adds a warning that this combined access would be valuable to an attacker. Each agent should therefore have its own identity, be limited to the sources it needs, and treat what it reads in logs as untrusted input.